**When the full request logs are not the whole record**

Mei analyzes Claude Code sessions for an automation team that works in Code Mode. She records the complete request and response JSON and assumed it held everything, so she planned to drop the two tool-logging switches as duplicates.

That assumption fails in Code Mode. `OTEL_LOG_RAW_API_BODIES` emits the Anthropic Messages API bodies as `api_request_body` and `api_response_body` log events. In Code Mode, however, a telemetry backend can receive output through `OTEL_LOG_TOOL_DETAILS` (tool parameters) and `OTEL_LOG_TOOL_CONTENT` (tool content in the `tool.output` span event) that those bodies lack. Mei keeps all three on:

```bash
export OTEL_LOG_RAW_API_BODIES=1
export OTEL_LOG_TOOL_DETAILS=1
export OTEL_LOG_TOOL_CONTENT=1
```

All three are disabled by default, and `OTEL_LOG_TOOL_CONTENT` requires tracing. Raw bodies can include the entire conversation history, and the value `1` truncates them at the content limit, 60 KB by default.